A string returned through Claude structured outputs can be longer or shorter than the length limits written in its schema. Suppose a headline field is declared like this:

```json
{ "type": "string", "maxLength": 60 }
```

The Claude API accepts `maxLength`, and likewise `minLength`, without enforcing either keyword. Verifying that the headline fits in 60 characters is therefore a job for the application's code. On Claude 5.5 and earlier models, certain schema rules are different.